The deal-sourcing skill in Anthropic's anthropics/financial-services repository ends its discovery step with a shortlist of private equity targets. Each entry gives the company's name, a description, estimated revenue or size, location, the founder or CEO's name, the website, and why the company fits the investment thesis. The skill prioritizes quality over quantity and states that "5 well-researched targets beat 20 generic ones".